Picture a service that starts Claude Managed Agents sessions and has nothing to do until one of them goes idle. It could hold a server-sent events (SSE) stream open, or it could poll the API on a timer. A third option avoids both: expose an HTTPS endpoint, register it in the Console, and let Anthropic POST to it when the state changes. Those POST requests are Managed Agents webhooks.